**Q: Audits, transfers, deletion, liability: what's the dpa-review checklist for those four?**

Anthropic's dpa-review skill (privacy-legal plugin, claude-for-legal repository) looks for the following in a Data Processing Agreement:

- **Audit rights:** method (report vs. on-site), frequency, notice and cost allocation. On-site audits on tight notice are the common fight.
- **International transfers:** an identified transfer mechanism, supplementary measures and a transfer impact assessment reference. Outdated or missing mechanisms are the usual problem.
- **Deletion/return:** a post-termination timeline, certification and a backup carveout. The skill flags "commercially reasonable" deletion as unclear.
- **Liability:** whether it sits within the MSA cap or is separate, plus carveouts. The skill describes uncapped data breach liability as existential.